**Briefing: the Code with Claude build session on Claude Managed Agents**

"Build a production-ready agent with Claude Managed Agents" is a session listed under Code with Claude on claude.com. Its page is at https://claude.com/code-with-claude/session/sf-build-a-production-ready-agent-with-claude-managed-agents.

**Format.** The listing calls it "a hands-on build session for Claude Managed Agents." The description addresses attendees directly and makes them the ones who carry out the work.

**Subject.** The product at the center of the session is Claude Managed Agents, and the thing that attendees build with it is an agent that the listing describes as production-ready.

**Starting point.** Attendees begin from scratch, according to the listing, and take the agent through to deployment.

**Sequence.** The description gives the plan in one sentence, written in the future tense: "You'll deploy a production-ready agent from scratch, then debug and monitor it live in the developer console." Deployment therefore comes first. Debugging and monitoring follow, and both apply to the same agent that the attendee has just deployed.

**Tool.** The developer console is the one tool that the description names besides Claude Managed Agents. It is the place where the live debugging and monitoring are to happen.